A session with an empty conversation used to keep running for 5 minutes after a Claude Code user pressed `←` and then quit. Version 2.1.326 (November 16, 2026) ended that session instead, for three ways of quitting: Ctrl+C pressed twice, Ctrl+D pressed twice, and the `/exit` command. The change was made to agent view.